**How much control does a built-in dream give you?**

Two settings shape how a dream in Claude Managed Agents treats its inputs. A dream, offered in research preview on the Claude API, takes an agent's memory store and past session transcripts and synthesizes a new, reorganized store.

The first setting is the model, which runs the dreaming pipeline. The choice is limited to `claude-fable-5-2`, `claude-fable-5-1`, `claude-fable-5`, `claude-opus-5-6`, `claude-opus-5-5`, `claude-opus-5`, `claude-sonnet-5-6`, `claude-sonnet-5-5`, `claude-sonnet-5`, `claude-haiku-5-5`, `claude-opus-4-8`, `claude-opus-4-7` and `claude-sonnet-4-6`.

The second is `instructions`, an optional field spelled `Instructions` in the C# and Go SDKs. Its text influences every stage: which material gets a close reading, which entries are merged or dropped, and how the output store is laid out. Three kinds of guidance suit it:

| Kind of guidance | Example wording |
| --- | --- |
| Focus area | "Concentrate on how the user likes reports formatted." |
| Content to keep unchanged | "Preserve the product glossary as written." |
| Convention for the whole store | "Group memories by project." |

When those two settings are not enough, the alternative is a dream of your own. The Claude Cookbook recipe "Dreaming with a dynamic workflow" demonstrates one built from prompts and models that you choose. That route puts the timing of each run, the selection of transcripts and the handling of those transcripts in your hands.